# How Claude Code Reads CLAUDE.md

`CLAUDE.md` is an ordinary markdown file that gives Claude Code standing knowledge about a project. It plays the part of the briefing a capable new teammate receives on the first morning: how the team works, what to stay away from, and where the important pieces are. Claude Code reads it automatically at the start of every session in that directory. A user never has to mention the file in a prompt or attach it, because if it exists, Claude has already read it.

## Several files, merged

More than one `CLAUDE.md` can apply at once. Claude Code checks several locations and merges their contents, moving from broad to specific:

1. `~/.claude/CLAUDE.md` covers every project on the machine. It suits personal preferences such as "I use pnpm, not npm" or "always suggest tests."
2. `<repo-root>/CLAUDE.md` covers the current project.
3. `<subdir>/CLAUDE.md` covers one subdirectory and carries rules for that module, for instance when `frontend/` and `api/` follow different conventions.

## When and how the content arrives

Timing depends on where a file sits. The files at and above the working directory are read when the session starts. Their content reaches Claude as a user message placed immediately after the system prompt, and it is not embedded inside the system prompt itself. Nothing is summarized or truncated along the way, so Claude sees the text as written.

Subdirectory files follow a different schedule. Claude Code leaves them unloaded at session start and brings one in on demand, at the point when Claude reads files in that subdirectory. In a session started at the repository root, the rules in `api/CLAUDE.md` enter the conversation once Claude reads something under `api/`.